Repeatedly explaining a research project to Claude, keeping up with new papers, and judging whether a newly released model handles one's own work better are three problems a scientist may have. A workspace that already holds knowledge of the research addresses the first, an agent that reports weekly on new papers in the field addresses the second, and a benchmark of five tasks addresses the third. Learners build all three in AI Fluency for Scientists (beta) on Claude Academy.